A landlord who manages a few flats wants to fill in a lease form and place his initials on each page with Claude's help. He has put it off because he expects to create an account somewhere, generate a secret key, and paste it into a settings file.

That step does not exist for the PDF Viewer plugin (`pdf-viewer`) in Anthropic's knowledge-work-plugins GitHub repository. The plugin uses a local MCP server, `@modelcontextprotocol/server-pdf`, instead of a remote connector, and this server needs no API keys or authentication. It runs on his own computer via `npx` and is auto-installed.

What he does need is Node.js 18 or later, plus internet access if the PDF is remote. With those in place, `/pdf-viewer:fill-form` fills the lease's form fields interactively, and `/pdf-viewer:sign` places a signature or initials image on the page.